A claims trainer at a regional carrier is preparing a session for new adjusters and wants one real case of AI handling a hard, regulated calculation instead of a simple sorting job. Anthropic's customer story about DXC Technology offers one. DXC, which runs core systems for the insurance industry, has its clearest example of advancing AI with Claude in workers' compensation, and the whole use case centers on a single number. That number is pre-injury average weekly earnings. It averages 52 weeks of gross earnings, and it determines what an injured worker receives while recovering. The trainer can present the case in that order: the line of business is workers' compensation, the input is 52 weeks of gross earnings, and the result sets the worker's payments during recovery.